**Q: We rolled out Claude Desktop under Claude for Government, and one of our analysts doesn't see Microsoft 365 anywhere in her connectors. Is her install broken?**

Probably not. The Microsoft 365 connector stays off for a member until a **Microsoft 365** card containing both a **Tenant ID** and a **Client ID** is in effect for that person. Those two IDs identify the application your agency registered in Microsoft Entra. Open the Config page, fill in the card, save it, and have her restart Claude Desktop. If **Microsoft 365** is still absent after the restart, look her up as a member to see which level's card she actually receives, since the card you completed may not be the one that applies to her.